**Why a Claude Code marketplace entry can lack `installLocation`**

A script that expects a cache path for every plugin marketplace will find none for a claude.ai marketplace you have added, because such a marketplace has no local clone. Where `installLocation` would be, the JSON object has `marketplaceId` and `organizationUuid`, its identifiers on claude.ai. A `status` field is present too, while `scope` shows up only if one is recorded. These entries appear when you run `claude plugin marketplace list --json`.